The estimated date when a Claude for Government credit balance hits $0 can be read from a projection that extends the account's 7-day pace (combined average daily spend of its active organizations over the trailing 7 days) into the future. A step down in that line falls on the final day that expiring credits can be used, and its size equals what would be left unspent. This is the Credit burndown chart, in the Self-managed tiers view of the Analytics page, which also marks past credit additions and expiries.